**Size facts in Claude Approvals conditions**

`pr/files_changed`, `pr/files_added`, and `pr/files_removed` count files over the whole pull request. `rule/files_changed`, `rule/files_added`, and `rule/files_removed` count only among the files that the rule's `paths` patterns match. The two kinds can be compared in one condition in `.claude/approvals.yml`. `pr/diff_lines` holds the changed lines in the whole pull request, with one caution: a single binary file, such as an image, can put the count above any number that you set.

```yaml
"rule/files_changed = pr/files_changed"
"pr/diff_lines <= 20"
```